Starting with a broad investment thesis and ending with final insights is the path that one private-market connector promises to users of Claude. Along the way, its marketplace listing claims, the connector surfaces opportunities that no one else can. That promise, and the claim of finding what others miss, come from the Claude marketplace listing for Grasp, a connector for finding, screening and analysing private-market opportunities.